**I'm writing the build step for a PHP service that will use Claude Managed Agents. Is requiring the Anthropic SDK by itself enough, and does the version matter?**

Require two packages. The setup for Managed Agents in PHP installs Guzzle alongside the SDK in a single command:

```bash
composer require "anthropic-ai/sdk" "guzzlehttp/guzzle"
```

The version matters as well. Anthropic's PHP Managed Agents examples need SDK 1.0.0 or newer, so check which release of `anthropic-ai/sdk` your build resolves. On versions before 1.0.0, most `::with()` calls require a `type:` argument that those examples leave out. With both packages installed, import `Anthropic\Client` and reach the Managed Agents resources through `$client->beta`.